If you'd rather add plugins in a terminal than on the Plugins page of claude.ai or the Claude desktop app, the product to use is Claude Code, whose command line handles both installing plugins and managing them. Plugins are bundles of skills, MCP connectors, commands, and agents. Some of their parts run code: agents and hooks can execute commands on the computer where Claude Code is running, and a mod runs inside Claude Code and can change what it does and shows.